Marek wants Claude Code to handle his library's version bumps and tags, but he worries that Claude might decide by itself that it's time to ship. Pushing a tag triggers publishing, so he wants to be the one who starts it.

He can write the workflow as a skill, a procedure saved in a `SKILL.md` file, and put `disable-model-invocation: true` in its frontmatter. That setting is meant for workflows with side effects: Claude can't launch the skill itself. Saved at `.claude/skills/release/SKILL.md`, a shortened version reads:

```markdown
---
name: release
description: Cut a new release. Bumps the version, writes the changelog entry, tags it and pushes the tag so CI can publish.
disable-model-invocation: true
---
1. Make sure you're on main with a clean tree. If not, stop and ask.
2. Run `pnpm changeset version` and commit the result.
```

The numbered steps run only when Marek types `/release`.